`base_url` lets you give the Anthropic SDK's Microsoft Foundry client its full address directly. It cannot be combined with `resource`, the parameter from which the SDK would otherwise construct `https://{resource}.services.ai.azure.com/anthropic/`. This Python example uses `base_url` and leaves `resource` out:

```python
import os
from anthropic import AnthropicFoundry

client = AnthropicFoundry(
    api_key=os.environ.get("ANTHROPIC_FOUNDRY_API_KEY"),
    base_url="https://example-resource.services.ai.azure.com/anthropic/",
)
```